**Querying a CSV without pasting it into the prompt**

Rows of a large table pasted into a Claude API prompt all count as input tokens to process. An alternative lets the model run queries against the data inside a sandbox, so the context receives nothing but the code it wrote and the results that came back. This works by mounting the CSV into the code execution tool. Measure it with an eval before adopting it, since it may introduce another call or extra tokens later in the task.